Before a TypeScript project adopts the reference custom tool loop for Claude Managed Agents (beta), its SDK has to support permission policies on custom tools. Under such a policy, a custom tool call may be allowed, denied or held until a `user.tool_confirmation` event answers it. A project pinned to an older SDK needs an upgrade first, because that support begins with version 1.19.0 of `@anthropic-ai/sdk`, and the loop requires that release or a later one.